`anthropic_rate_limits` is a data source in the Anthropic Terraform provider, which is installed from the source address `anthropics/anthropic` and is in public beta. It reads an organization's rate-limit entries and returns them in a read-only list named `items`. The data source accepts three arguments, all of them optional: `group_type`, `max_items` and `model`. Because the provider is beta pre-release software, Anthropic warns that breaking changes may require updates to a configuration.

```hcl
data "anthropic_rate_limits" "all" {}

output "rate_limit_entries" {
  value = data.anthropic_rate_limits.all.items
}
```